**Every time we sign a new customer I open the last contract, swap the details and save a copy. Can the Propper plugin for Claude help me stop doing that by hand?**

That is the job of build-gen-template, one of the skills in the Propper e-signature plugin listed in the Claude marketplace. It turns a document that gets rewritten for every customer into a reusable template. The skill finds the values that change between copies, replaces them with merge fields, and declares the data behind them. A merge field is a placeholder that is filled with a specific value when a document is generated. The result fits one of Propper's listed purposes, which is generating documents from templates.